The setup component of Anthropic's MCP tunnel Helm chart (Claude Platform, research preview) runs under a dedicated ServiceAccount in the release namespace. Its name follows Helm's `fullname` convention; release `mcp-tunnel` yields `mcp-tunnel-setup`. For any other release name, confirm the name before creating the Workload Identity Federation rule:

```bash
helm template <release> ... | grep -A2 'kind: ServiceAccount'
```